Logs from a recipe and meal-planning assistant on Claude Sonnet 5.5 show dropped reasoning now and then. Nobody edited any history, but the entries line up with a server-side fallback to Claude Sonnet 5.

The cause is the Claude API's model check, which asks whether the current model reads a `thinking` block (saved reasoning) from the model that produced it. Claude Sonnet 5 does not read Claude Sonnet 5.5's blocks. The request returns 200, the blocks are left out of that call, and with the beta header on the reason is `model_binding_mismatch`.

Five other models read Claude Sonnet 5.5's blocks: Claude Opus 5.5, Claude Fable 5.2, Claude Mythos 5.2, Claude Opus 5.6 and Claude Sonnet 5.6. This applies on every platform that offers both models. Where the developer routes a conversation onward and wants the reasoning kept, the target should be one of these five.